**Our frontend renders every content block Claude returns. Any reason to filter out the `compaction` one?**

*I figured Claude Sonnet 5.6 strips hidden values from it by default.*

Filter it out. The `compaction` block holds the summary that threshold compaction (beta, `compact_20260112` edit in the Claude Messages API) writes to replace older context, and it shouldn't be displayed to end users.

You're partly right about the default. On Claude Opus 5.6 and Claude Sonnet 5.6, the default summarization prompt tells Claude to leave out values that your system prompt or system messages say not to reveal. That is an instruction rather than a guarantee, and a summary can still include confidential values. Keep appending the full response, block included, to the messages you send back to the API, and skip the block only when rendering.